`medium` is the default effort for Claude Opus 5.5, and `low` sits beneath it. Anthropic measured both against `high` on its SWE-bench Pro coding subset. At `medium`, Opus 5.5 scored about 2.5 points under `high` and cost about 70% as much per task. At `low`, the score was about 8 points under `high` and the cost per task was about a third. Anthropic computed these cost ratios from unrounded costs. Effort is the setting on Claude Platform that trades cost against intelligence for each request.